# Troubleshooting the MCP tunnels quickstart

These entries apply to the local Docker Compose quickstart for MCP tunnels, a research preview feature of Claude Platform that connects Claude to a private MCP server. The stack has a proxy (`mcp-proxy`), a `cloudflared` container and a sample server (`hello-mcp`) routed under the subdomain `echo`.

**The log checks print nothing.** On macOS or Linux, the stack is launched and inspected like this:

```bash
docker compose up -d
docker compose logs mcp-proxy | grep "route configured"
docker compose logs cloudflared | grep "Registered tunnel connection"
```

Empty results right after launch can simply mean that the containers are still coming up, which takes a few seconds. Repeat the log commands. In PowerShell, swap `grep` for `Select-String`.

**It is unclear what healthy output looks like.** Expect a single `route configured` line naming `echo` from the proxy, and four `Registered tunnel connection` lines from `cloudflared`.

**The server's card says Connect or Needs vault.** While you create a session in the Claude Console, the MCP server card can show either label. The sample server has no authentication, so neither label calls for any action.

**A warning appears after you pick an environment.** The Console may report that the selected environment blocks MCP servers. The guidance titled "Use the tunnel in an agent" covers this case.

**You want proof that the whole path works.** Once the session exists, send "Use the hello tool to greet tunnel." A tool call and then its result confirm the tunnel end to end.